**Q: I customized the spinner words in the Claude Code CLI. Is there an equivalent in the VS Code extension? And can I get rid of that graduation cap icon?**

Yes to both. `claudeCode.spinnerVerbs` sets the verbs that the conversation spinner rotates through while a turn runs. It uses the same `mode` and `verbs` fields as the CLI's `spinnerVerbs`, and its default value is:

```json
{"mode": "append", "verbs": []}
```

Put your own words in the `verbs` list.

The graduation cap icon is the extension's onboarding checklist. Turn on `claudeCode.hideOnboarding`, which defaults to `false`, to hide it. Both settings are found by searching VS Code's settings for their full names.